# Annotated Reference: Bash Parsing Commands for `.local.md` Settings

Claude Code plugins that follow the plugin-settings skill from Anthropic's plugin-dev toolkit store configuration in `.claude/plugin-name.local.md`. That file opens with YAML frontmatter between `---` lines and continues with a markdown body. The skill parses it with `sed`, `grep` and `awk`. In the commands below, `$FILE` holds the path of the settings file.

## Frontmatter

```bash
FRONTMATTER=$(sed -n '/^---$/,/^---$/{ /^---$/d; p; }' "$FILE")
```

The output is everything lying between the `---` markers, with the marker lines deleted. Each field command below works on this variable.

## String field

```bash
VALUE=$(echo "$FRONTMATTER" | grep '^field_name:' | sed 's/field_name: *//' | sed 's/^"\(.*\)"$/\1/')
```

Three filters follow the `echo`. The first finds the line, the second drops the key, and the last removes double quotes that surround the value.

## Boolean field

```bash
ENABLED=$(echo "$FRONTMATTER" | grep '^enabled:' | sed 's/enabled: *//')
```

The skill's boolean technique omits the quote-stripping `sed`. The result is compared as a string, as in `if [[ "$ENABLED" == "true" ]]; then`.

## Numeric field

```bash
MAX=$(echo "$FRONTMATTER" | grep '^max_value:' | sed 's/max_value: *//')
```

A number is extracted with the same two filters as a boolean, again without quote removal. The difference lies in the test, which is numeric: `if [[ $MAX -gt 100 ]]; then`.

## Markdown body

```bash
BODY=$(awk '/^---$/{i++; next} i>=2' "$FILE")
```

This command reads the file itself rather than `$FRONTMATTER`. It counts the `---` lines in `i` and prints once the count reaches two, so it returns the content after the second, closing marker.